One slow MCP server may need to stay quiet longer than the others without Claude Code aborting its tool calls as idle, meaning that no response or progress notification arrived in time. The environment variable `CLAUDE_CODE_MCP_TOOL_IDLE_TIMEOUT`, which needs Claude Code v2.1.187 or later, overrides the idle defaults for network and stdio servers in general. A single server can be given more room in `.mcp.json` through its own `timeout`. Provided the number is 1000 or higher, that server's idle window becomes no shorter than the number given.